A provisioning tool that serves both kinds of Anthropic organization can't share one list of role values. For a Claude Enterprise organization, the values the API can assign are limited to `user` and `managed`. For a Claude Console organization, the roles are `admin`, `billing`, `developer`, `claude_code_user` and `user`. When the tool sets a role inside a workspace rather than across the organization, it picks from the workspace roles: `workspace_admin`, `workspace_billing`, `workspace_developer` or `workspace_user`.